Automatic retries in Claude Code re-send a request that hit a transient failure. Claude Code makes up to 10 retries with exponential backoff, waiting longer between successive attempts, before it shows an error. A failure that arrives partway through Claude's response is not always retried. Any runtime error that Claude Code displays has therefore already been through whatever retries apply to that kind of failure. The behavior is shared by the CLI, the Desktop app and cloud sessions, which all wrap the same Claude Code CLI.